**Q: So I'm adding Zoom sign-in to a phone app, and there's no server session to stash anything in. Where does the anti-forgery value live between the redirect and the callback?**

Put it in secure storage. That anti-forgery value is the OAuth `state` parameter, and the Zoom plugin's OAuth guide (in Anthropic's knowledge-work-plugins repository) shows this pattern for mobile apps without server-side sessions:

```javascript
// Store state in secure storage
const state = generateRandomString();
await SecureStore.setItemAsync('oauth_state', state);

// Verify in callback
const storedState = await SecureStore.getItemAsync('oauth_state');
if (receivedState !== storedState) {
  throw new Error('CSRF detected');
}

// Clean up
await SecureStore.deleteItemAsync('oauth_state');
```

The app saves the value under the key `oauth_state`, reads it back in the callback and compares it with the state it received. A mismatch throws a "CSRF detected" error, signalling Cross-Site Request Forgery. After the check, `SecureStore.deleteItemAsync('oauth_state')` removes the value.